To keep a token issued to another organization's Claude Code environment from being accepted by your service, compare it against your own environment ID. That ID looks like `ccpool_...`; copy it from your environment's detail dialog on the **Cloud environments** admin page, or read `ccr:pool_id` from one of the environment's session tokens. The claim to test is `aud`, an array that must include the ID or the token gets rejected. This applies to `CLAUDE_CODE_SESSION_ACCESS_TOKEN` in self-hosted environments, a public beta on Team and Enterprise plans.